Tutors on a language-lesson marketplace each link their own tools to an agent, and the developer needs to tell whose stored logins are whose. His first idea was to squeeze the database ID into a name such as "Alice-usr_abc123".

A vault in Claude Managed Agents, the object that holds credentials for MCP servers, has a separate field for each purpose. In the Go SDK, `anthropic.BetaVaultNewParams` takes `DisplayName` for a readable label, such as the end user's name. It also takes `Metadata`, a `map[string]string`, where a key like `external_user_id` can point to that person's record in the developer's own system.

```go
vault, err := client.Beta.Vaults.New(ctx, anthropic.BetaVaultNewParams{
    DisplayName: "Alice",
    Metadata:    map[string]string{"external_user_id": "usr_abc123"},
})
if err != nil {
    panic(err)
}
```

The returned `vault.ID` is what later goes into a session's `VaultIDs` when the agent works for Alice.